**Full list of what a create call for Claude API user profiles accepts? Anything off-limits?**

A user profile represents one end customer, and `POST /v1/user_profiles` accepts `access_type`, `name`, `metadata`, and `external_user_details`. Inside `external_user_details` you can send `entity_type`, `country`, `reference_id`, `onboarded_at`, `account_status`, `name_hash`, and `email_hash`. Every field is optional, with one exception: an end customer who buys API access from you needs `access_type` set to `passthrough`. As for what's off-limits, keep protected health information (PHI) out of every field, because the user profiles API isn't a HIPAA-eligible service.